# The Compliance API catch-up loop, annotated line by line

The Activity Feed of Claude's Compliance API lists `Activity` records, and a cursor is an opaque string that marks a position in that list. A catch-up loop collects whatever was recorded since the previous poll:

```text
cursor = stored_cursor
loop:
  page = GET /v1/compliance/activities?before_id={cursor}&limit=5000
  store(page.data)
  if page.first_id is not null:
    cursor = page.first_id
  if not page.has_more: break
persist(cursor)
```

**`cursor = stored_cursor`** loads the position that the last completed run saved. Cursors survive key rotation, so a value saved under an earlier API key is still valid.

**`GET ...`** is shorthand for this request, where `before_id` holds the `first_id` of an earlier response:

```bash
curl --fail-with-body -sS -G \
  "https://api.anthropic.com/v1/compliance/activities" \
  -H "x-api-key: $ANTHROPIC_COMPLIANCE_ACCESS_KEY" \
  -H "anthropic-version: 2026-10-21" \
  --data-urlencode "limit=5000" \
  --data-urlencode "before_id=activity_01DeFgHjKmNpQrStUvWxYzAb"
```

The response is the page that sits next to the cursor. It isn't necessarily the most recent page in the feed.

**`store(page.data)`** writes the activities out before the in-memory cursor moves.

**`if page.first_id is not null`** guards the assignment. When a response carries no `first_id`, the loop keeps the cursor that it already has.

**`if not page.has_more: break`** is the only exit. While `has_more` is `true`, newer pages lie between this response's `first_id` and the present, and each pass moves one page closer to now.

**`persist(cursor)`** sits outside the loop and runs once. Saving the cursor belongs after `has_more` has turned `false`, because until then the run has not caught up. If the job stops early, the newer pages stay unread until the loop finishes or the job runs again.